Cube Solver is a plugin listed in the Claude marketplace for getting a mixed-up 3x3 puzzle cube solved. The user describes the cube in one of two ways, by sending photos of the six sides or by typing the colors. Claude then makes a sheet of instructions in which every turn appears as a numbered picture with an arrow. That sheet also shows how the front of the cube has to look after every five turns.